Firewall configuration for an MCP tunnel on Claude Platform (research preview) comes down to three outbound paths, one per component. The setup component talks to `api.anthropic.com` on 443 TCP during provisioning and token rotation. At runtime, cloudflared, Cloudflare's tunnel connector, connects to the tunnel edge at `198.41.192.0/19` and `2606:4700:a0::/44` on port 7844, over both TCP and UDP. Also at runtime, Anthropic's proxy component connects to your upstream Model Context Protocol (MCP) servers on whatever ports and protocols you configured for them.